In a Claude Enterprise MCP tunnel, `request_host` tells you which connector a `request completed` line belongs to. These lines come from `mcp-proxy`, the proxy of the tunnel stack, and the field contains the connector's hostname. For a connector whose URL is `https://docs.abc123.tunnel.anthropic.com/mcp`, look for `docs.abc123.tunnel.anthropic.com`. A second field on the same line, `status`, records the response of your MCP server. On Docker Compose, this command lists the recent lines:

```bash
docker compose logs --since 2m mcp-proxy | grep "request completed"
```